On-demand compaction (Claude API beta `compact-2026-09-04`) stops sending everything before the `compaction` block, yet the summarized messages still matter. The kept turns, which follow the block, are checked against those messages as they stood at the moment the compaction request was sent. Editing them between that request and adoption of the block is therefore off limits. While waiting for the summary, a harness may keep taking turns against the full history, as long as it only appends and leaves what was already sent untouched.